The support director at an online bike shop has approval for AI to draft replies to customers. The shop's AI policy has one broad sentence about improving products, and he asks the company's lawyer whether that sentence is enough.

A matching case appears in the policy-monitor skill of the ai-governance-legal plugin, from the GitHub repository anthropics/claude-for-legal, as its illustrative example of an ADVISABLE update. That class covers practices that are defensible without a policy update but cleaner with one. In the example, the policy says "we use AI to improve our products and services." An AI Impact Assessment (AIA) approved an AI feature for customer support drafts.

According to the skill, the policy technically covers the feature but is vague. It advises more specific language so that customers know what they are interacting with.